**Is there a spare copy somewhere?**

After a four-day outage of the company's cloud bucket, the lead developer of a crossword-hint app drafts a support message asking Anthropic to send over whatever it held onto while the bucket was down.

For the earliest requests there is nothing to send. The app's workspace uses customer-owned storage in Enterprise Frontier Safeguards (EFS, in beta), which keeps Sealed Safety Data in a bucket in your own cloud account. When a write fails, Anthropic retries it, but by about 72 hours after the request it stops retrying and deletes the data. That data doesn't go to Anthropic-managed storage, and nobody can recover it. The safe deadline is earlier: restore the bucket within about 46 hours of the request and keep each workspace on it. The developer should still report the failure to the Anthropic account team.